Over a weekend, a climbing gym's developer hand-wrote a test set and grader for a route-description writer that uses Claude. It runs cleanly, and he intends to do only the short list of pre-flight checks before tuning prompts.

The `/claude-api hillclimb` flow, which iterates on an app against a fixed eval, asks for more in this situation. An eval that was not produced by `/claude-api build-eval` has never been through the eval audit, a checklist covering its cases, its runner and its grader. The flow runs that audit in Step 0, before the climb.

The short list he has in mind is Step 0.5, "Prove the eval can be climbed". Those checks are the must-pass subset of the audit and not the whole checklist, so passing them does not replace auditing his home-made eval in full.